**Hand-rolled HTTP client, no SDK. Streaming a Managed Agents subagent thread returns Not Found. What should I check?**

A 404 on a Claude Managed Agents stream URL points to one of three things:

1. **The path is wrong.** A thread streams from `GET /v1/sessions/{sid}/threads/{tid}/stream`, and the session streams from `GET /v1/sessions/{id}/events/stream`.
2. **An ID is wrong.** Recheck the session ID and the thread ID. `GET /v1/sessions/{sid}/threads` lists the session's threads.
3. **The managed-agents beta header is missing.** The thread endpoints are beta-gated, so for a request without that header they don't exist.

The third cause is easy to overlook when you build requests yourself, because the status reads like a bad URL even when the path and both IDs are correct.